`default_role` or a group pattern such as `*` must not hand `admin` to everyone when self-hosted Claude Managed Agents goes from 0.17.0 or earlier to 0.20.0, or the server doesn't start. Grant `admin` to named groups only, and expect callers with a lower role to see just what they created. The sample server API key, `<pick-a-strong-server-api-key>`, blocks startup as well. It is publicly known and needs replacing.